Elena's edtech startup is moving from Amazon Bedrock to Claude Platform on AWS. Her script checks how large a tutoring prompt is before sending it, and she plans to change only the hostname in its URL. That edit is incomplete.

For Claude's beta token-counting endpoint, which counts the tokens in a Message without creating it, the two addresses differ in path as well as host:

```
Amazon Bedrock:
https://bedrock-mantle.$AWS_REGION.api.aws/anthropic/v1/messages/count_tokens

Claude Platform on AWS:
https://aws-external-anthropic.$AWS_REGION.api.aws/v1/messages/count_tokens
```

On Claude Platform on AWS, the POST goes to the `aws-external-anthropic` host and `/v1/messages/count_tokens` follows directly, with no `/anthropic` segment. Elena therefore removes that segment. While she is in the script, she also switches the signing service to `aws-external-anthropic`, adds the `anthropic-workspace-id` header, and writes the model as `claude-opus-5-5`.